**Why a blocked domain is still reachable from one Slack channel (Claude Tag)**

If Claude reaches a domain from one Slack channel even though an admin blocked it at a wider scope in Claude Tag, look for an allow closer to the channel. It could be a domain entry on the channel or its workspace, including a `*` entry, or a connector there whose allowed websites include the domain. An allow at a scope narrower than the block's takes priority, so Agent Proxy forwards what that scope permits. A block on **Slack** holds everywhere only when no workspace or channel allows the domain.